Five parts are stacked vertically on the slide that summarizes recent funding rounds. Reading downward, they are the "DEAL FLOW DIGEST" header with period, sectors and date; four stat cards side by side; the Key Takeaways with company logos beside them; the Top Deals table; and the footer, which names S&P Global Capital IQ under "Sources" and carries the AI disclaimer, "Analysis is AI-generated — please confirm all outputs". This arrangement is the slide layout prescribed by S&P Global's funding-digest skill in the anthropics/financial-services repository.